**Overheard at a hackathon: "It's on the list, so it's approved, right?"**

Priya and Oleg had a weekend to build a demo on the Claude API, and they wanted Claude to use an outside service through a remote MCP server, a server that makes services and tools available over the MCP protocol.

"I'll pick one of the examples Anthropic shows in the Claude Platform documentation," Oleg said. "Those are Anthropic-approved."

Priya disagreed. "They're third-party services designed to work with the Claude API. Anthropic doesn't own them, doesn't operate them, and doesn't endorse them. A place on that list isn't a recommendation."

"Then what does Anthropic give us?"

"The MCP connector API. That's what we use to connect Claude to whichever remote server we choose. And we should only choose one we trust."

Oleg scrolled through the examples. "None of these covers the service we need anyway."

"Try GitHub. The repository modelcontextprotocol/servers, at https://github.com/modelcontextprotocol/servers, is where you find hundreds more MCP servers than those examples."

A few minutes later he had a candidate. "Can I hook it up now? It's only a demo."

"Look at two things first," Priya said. "Review the server's security practices, and review its terms. That applies to each server, whether we found it among Anthropic's examples or through GitHub, and it happens before connecting."

"And if I don't like what I read?"

"Then we don't trust it, we don't connect, and we look for another one."

Oleg opened the provider's terms and started reading while Priya worked on the demo's interface.